"Not yet covered" calls for a retry the first time and an escalation if it persists. When verifying a file of events against Anthropic's Access Transparency transparency log (beta), the tool gives a covering checkpoint up to a minute to be published, since it has no later run to settle the event. Seeing the same event uncovered on two runs a day or more apart is a verification failure, handled like exit status `1`. The status that `axt-verify events FILE` returns for the uncovered case is `3`.